**Q: I assumed an MCP server remembers the client's version and capabilities from earlier in the connection. Isn't that how it works?**

Not in Model Context Protocol (MCP) version `2026-07-28`. MCP is stateless: every request contains all the information needed to process it, so servers infer nothing from previous requests. Each request carries the protocol version and the capabilities (supported features and operations) relevant to it in its `_meta` field. Clients should also identify themselves there unless configured not to. This `_meta` value shows all three:

```json
{
  "io.modelcontextprotocol/protocolVersion": "2026-07-28",
  "io.modelcontextprotocol/clientInfo": {
    "name": "example-client",
    "version": "1.0.0"
  },
  "io.modelcontextprotocol/clientCapabilities": {
    "elicitation": {}
  }
}
```

With that metadata on every request, the server can process each one on its own.